**Too much machinery in the conversation**

Callum is a product manager who uses Claude in VS Code to make small copy changes. He scrolls past long stretches of tool activity and reasoning to find the actual answer, and the only progress detail he cares about is the checklist of remaining steps.

The `claudeCode.focusView` setting in the Claude Code VS Code extension suits him. When on, it hides tool calls, tool results, and thinking behind expandable rows, so the detail is still there if he expands a row. The default is `false`, and the setting requires extension v2.1.221 or later.

On v2.1.225 or later, Claude's latest to-do list stays visible while the rest is tucked away, which gives Callum the checklist he wants. He enables it by searching VS Code's settings for `claudeCode.focusView` and turning it on.